A platform engineer at a biotech lab tries to build an inventory of agent setups by parsing past sessions. She wants each session's starting instructions, the tools on offer, the connected MCP servers, and the references behind cited answers.

Session transcripts from the Claude Compliance API, available for Claude Enterprise data, lack most of that. Neither local transcripts (sessions on users' machines) nor remote transcripts (sessions in the cloud) contain tool definitions or MCP server configuration. Tool activity is present, so she can see tools being used without seeing how they were defined.

Local transcripts have two further omissions. Their `text` blocks come without citation metadata, and a marker message stands in for the system prompt. Her parser must avoid recording that marker as the real instructions. The setup inventory has to come from wherever the lab keeps its configuration.